**Customize > Connectors and the "+" menu**

The Customize > Connectors page, at claude.ai/customize/connectors, is one of two places where users control which connectors Claude can use in Claude Cowork. The other is the "+" menu in the chat box. These controls sit alongside Cowork's modes (Manual, Auto, and Skip), which determine when Claude asks permission before an action such as using a connector.